Treating the Managed Agents session event log as the single source of truth shapes how the Chat SDK × Claude Managed Agents quickstart handles the card that ends a research turn. Because the card is not an `agent.message`, it does not exist in the log, and the quickstart does not save it anywhere else either. When a conversation is replayed, the card is reconstructed turn by turn from `agent.tool_use` events and `processed_at` timestamps. That re-derivation happens in the `/api/history` route.